Raw audio from a Zoom meeting arrives on Linux as 16-bit PCM, mono, at 16kHz or 32kHz, according to the Raw Recording guide in the Zoom plugin. To save it, C++ code takes the bytes from `GetBuffer()` and their count from `GetBufferLen()` on the `AudioRawData` object:

```cpp
void onMixedAudioRawDataReceived(AudioRawData *data) override {
    std::ofstream file("meeting.pcm", std::ios::binary | std::ios::app);
    file.write(data->GetBuffer(), data->GetBufferLen());
}
```

This callback is an override placed in a class derived from the Zoom SDK's `IZoomSDKAudioRawDataDelegate`.